Imagine two applications being moved to Claude in Microsoft Foundry. The first uses a model and features that both hosting options provide, so it falls among the majority of workloads, for which Hosted on Azure is recommended. The second relies on a model or feature that exists only with Anthropic hosting. That dependency points it to Hosted on Anthropic, and the application accepts Global Standard as its sole deployment type, with US Data Zone Standard unavailable.